An auction site's listing assistant stores Anthropic's cases in a table whose `organization_id` column can't be empty. Rows fetched over HTTP load fine, but every row loaded from the copies in the company's cloud bucket is rejected.

Those copies are Safety Case files, and they don't match the Safety Cases API (in beta, part of the Compliance API) field for field. A Safety Case is a case from Anthropic that lists flagged messages in `transcripts`.

- Only the API has `type` and `organization_id`.
- Only the file has `schema_version`, `transcripts[].object_key` and `derived_data_object_keys`.
- When there is no user profile ID, the file leaves out the `transcripts[].user_profile_id` key. The API sends `null` when there's none, and also when the message is more than 28 days old.

The column should be optional for file rows. In Python, `.get()` handles both shapes of a parsed transcript entry:

```python
profile_id = transcript.get("user_profile_id")
```